# Pre-release checklist: same code, different behaviour in Anthropic Python SDK version 1

Some lines need no edit to stay valid after the upgrade from `0.x`, yet they do something different. Search for these before shipping.

- [ ] **`isinstance(..., Stream)` on message streams.** For the `MessageStream` and `AsyncMessageStream` objects yielded by `client.messages.stream()`, the check used to pass with a `DeprecationWarning`, thanks to a compatibility shim. With the shim removed it returns `False`, and the guarded branch is skipped. Import `MessageStream` from `anthropic.lib.streaming` and test against it. `Stream` remains correct for a raw `create(stream=True)` stream.

- [ ] **Headers that share a name with one the SDK sets.** Names are compared case-insensitively in `default_headers`, `extra_headers`, `with_options(default_headers=...)` and the `ANTHROPIC_CUSTOM_HEADERS` environment variable. Your entry replaces the existing header where it used to travel beside it. `Anthropic(default_headers={"USER-AGENT": "my-app/1.0"})` therefore no longer sends `User-Agent: Anthropic/Python ...` as well.

- [ ] **One header name in two casings.** Only one line is sent now. If both values are needed, put them in a single comma-joined value.

- [ ] **Bedrock clients with `aws_profile`.** `AnthropicBedrock` and `AsyncAnthropicBedrock` take the AWS region from `aws_region=` first, then from `AWS_REGION` / `AWS_DEFAULT_REGION`, and last from the boto3 session configuration for the given profile. That argument played no part in region lookup before, so confirm which region the profile holds.

- [ ] **Bedrock clients with no region anywhere.** The warning and the fallback to `us-east-1` are gone, and construction raises `ValueError`. Pass `aws_region="us-east-1"`, export `AWS_REGION`, or configure the profile.